**Unfocused windows, waiting prompts, and mod audio**

A pending question, an unanswered permission prompt, or a window without focus can each silence a mod's audio in the Claude Desktop app. The behavior concerns Claude Code cloud sessions in the Code tab: any clip that begins under one of those conditions is dropped unless it loops. Give the window focus with a click, or answer whatever is waiting, then fire the clip once more. The rule covers clips a mod (a plugin with hooks) starts by calling `$.audio.play`.